Refund requests at a ski resort go to staff for approval while an agent handles the bookings around them. After a failure, the developer restarts the conversation with a message, and a pending approval is suddenly void.

The agent runs on Claude Managed Agents (beta, header `managed-agents-2026-04-01`) with async tools, where each approval is a call from a script that waits on the developer. An `exhausted` error (a `session.error` with `retry_status` of type `exhausted`) from outside a model request came as the thread started to run again, and the thread idled with `retries_exhausted` while scripts were open. In that case the server ends all of them when the thread next runs, even scripts that wait on the developer. Their open calls close with `is_error` set to `true`, and an answer to a closed call has no effect on it. The app should remove closed approvals from the staff queue.